**Q: Total beginner here. What goes at the top of my Python file before I start a conversation with Claude through the Claude API?**

Import the `anthropic` package, create a client, and define your system prompt once as a constant. This setup is for a clothing shop's returns assistant:

```python
import anthropic

client = anthropic.Anthropic()
SYSTEM_PROMPT = ("You answer questions about returns for a clothing shop. "
                 "Unworn items can be returned within 30 days of delivery.")
```

Here `client` is the Claude API client, and `SYSTEM_PROMPT` holds the standing instructions, in this case Claude's role and the shop's return rule. Keep the system prompt the same during a conversation. If it changes, Claude's saved thinking no longer matches the conversation, and on some models, including Claude Opus 5.6, the API can then return a 400 error instead of a reply.